**Q: Where in the Console do I start a workspace for a customer who supplies their own bucket, and is there anything I can't undo?**

Open the Workspaces page of the Claude Console at platform.claude.com/settings/workspaces and follow **Create workspace**. Select **Enterprise Frontier Safeguards** (EFS), along with **Use this workspace exclusively for one of your customers**, their bucket for both storage settings, and their key if there is one. These steps apply to Claude Platform and need the Organization Admin role.

Several effects last. Access Transparency turns on permanently for the workspace, the workspace's customer can't be changed or removed, and attaching a key is permanent. Read what EFS changes and its rule against protected health information before you create it.